Progress summaries from subagents can be switched off in the Claude Agent SDK for TypeScript without changing `agentProgressSummaries` from `true`. An environment variable overrides that option, and it has worked since version 0.3.318, although it was first listed with the 0.3.323 release. The value that disables the summaries is `1`, and the variable is set like this:

```bash
CLAUDE_CODE_DISABLE_AGENT_PROGRESS_SUMMARIES=1
```